# Briefing: downtime records without a live CMMS connector

**Subject.** The downtime record contract (version 3) in Anthropic's claude-for-manufacturing plugin, which defines the stoppage record passed from the `breakdown-diagnosis` skill to the `daily-production-report` skill. A CMMS is a computerized maintenance management system, where a plant keeps its maintenance tickets.

**How common is this case?** It is the default. The CMMS that the contract uses as its worked example is Limble, and Limble is not among the plugin's four supported connectors. It is added through `custom-connector`.

**What stays the same.** The contract itself does not change, so the record keeps its shape.

**What differs in the values.** Three fields are affected:

- `maintenance_wo`, the maintenance ticket if one exists, is filled from exported maintenance history and not from live tickets.
- `cited_work_orders`, the list of maintenance work orders that support the leading cause, comes from exported history as well.
- `pm_adjustment_proposed`, which records whether a change to the PM (preventive maintenance) plan was drafted, may be false because the current PM interval was not readable.

In the contract's sample record, where an adjustment was proposed, these fields look like this:

```yaml
cited_work_orders: ["LMB-14022", "LMB-13781"]
pm_adjustment_proposed: true
maintenance_wo: LMB-14103
```

**What must change.** Disclosure is the one required change. The record is export-sourced, and the freshness banner in `daily-production-report` has to name it that way. The stated purpose is to stop anyone from taking a nightly export for the tickets of the current morning.